The custom-connector skill in Anthropic's Claude for Manufacturing plugin limits how a connector may authenticate: "Tokens and OAuth only. Never a password." The skill describes a password as a standing secret that has no expiry and no scope. A token, by its reasoning, is easier to control, since it can be scoped, rotated and revoked while leaving untouched everything else the account can do.